**How many Postgres connections a Claude apps gateway deployment can open**

Five database connections per replica is the most a Claude apps gateway opens with default settings, so four replicas can hold up to 20. That product, replica count times pool size, has to stay at or below the number of connections the PostgreSQL database has left for the gateway. The per-replica figure comes from the `store.max_connections` setting in `gateway.yaml`.